Skills and plugins stored on a member's computer behave differently by surface when a HIPAA-ready Claude Enterprise organization has applied the HIPAA configuration to Claude Code (local mode) and Cowork (local mode). In the terminal and in the Code tab of Claude Desktop they are available, unless managed settings turn them off. In Cowork they are off until an Owner turns on the Skills setting. Anthropic's Business Associate Agreement (BAA) does not cover them on any of these surfaces.